**How does Claude know what's worth searching for if the tools are hidden?**

*With the tool search tool, my deferred definitions aren't in context at the start. Can I give Claude a hint about what exists?*

Yes, use the system prompt. On the Claude API, add a short section describing the categories of tools available through search, for example:

```text
You can search for tools to interact with Slack, GitHub, and Jira.
```

After that, keep an eye on which tools Claude actually discovers. The discovered tools appear as `tool_references` in each `tool_search_tool_result` block of the response. If a tool you expected never shows up there, refine its description, for instance by adding keywords that match how users phrase the task.